NUnit 2 or MSTest v1 on modern .NET, JUnit 4 without the vintage engine, and `nose` on Python 3 are cases where a test framework or runner does not support the target of a version upgrade. When the delta catalog (`DELTA_CATALOG.md`) shows such a case, the code-modernization plugin gives the harness migration the whole of Phase 1 instead of ordering it as a leaf of the build graph. Planning and execution have to match here, so the uplift command applies the rule again when it runs. It is the first of three uplift overrides in the `modernize-brief` command.